`web_search`, the built-in tool that lets a Claude Managed Agents (beta) agent search the web for information, does not exist on Amazon Bedrock. That absence does not rule out web search on the platform. An agent there can use AWS's Web Search Tool in its place, and the path to that tool runs through Amazon Bedrock AgentCore Gateway. The built-in `web_fetch` tool is absent from Amazon Bedrock as well.